On Monday morning, an account executive named Sofia has a dozen open deals in commercial flooring and time to chase only a few. She also has a new proposal to send out, and one prospect needs access to a presentation.

The DocSend connector for Claude lists sales among its supported workflows. It connects Dropbox DocSend to Claude, and for sales its marketplace listing covers creating links for proposals and presentations, managing prospect access, understanding how buyers are engaging, and prioritizing next steps.

Sofia can make each request in natural language. She asks Claude to create a link for the proposal and to manage the prospect's access to the presentation. She then asks how her buyers are engaging with what she has shared and uses Claude's help to prioritize which steps to take next.